Each progress update in a Claude Messages API response occupies a thinking block of its own. The block sits immediately before the tool call that the note introduces. A progress update is a short note for the user, written between tool calls by supported models such as `claude-opus-5-5`. Its block is empty by default, which is why an app that renders only text blocks seems silent. The beta setting `thinking.display: "updates"`, sent with `thinking-display-updates-2026-08-18`, fills it in.